**Q: Can my customers pay for the Claude usage in my product themselves? Is that what "service tiers" are for?**

They can, but the feature is linked billing, not service tiers. Linked billing, a Messages API feature, lets your customers pay for the Claude usage in your product through their own Claude organization.

Service tiers on Claude Platform deal with capacity. They let a request use your organization's Priority Tier capacity. So if the question is who pays for usage in your product, look at linked billing. If the question is whether a request draws on Priority Tier capacity, look at service tiers.